# How to Export Zoom Meetings to CSV with the Zoom Plugin's Example

The Usage Reporting & Analytics guide in the Zoom plugin for Claude (`anthropics/knowledge-work-plugins`) defines an example function, `exportMeetingsToCSV(fromDate, toDate, outputPath)`. It works in three steps.

**1. Fetch every page of meetings.** The function calls `GET https://api.zoom.us/v2/report/users/me/meetings` with `from`, `to`, `page_size: 300` and `next_page_token`, and it authenticates with a Bearer access token. A page token is the value that asks for the next batch of results. The token starts as `null`, and a `do...while` loop repeats until a response returns none.

```javascript
const meetings = [];
let nextPageToken = null;

do {
  const response = await axios.get(
    'https://api.zoom.us/v2/report/users/me/meetings',
    {
      params: { 
        from: fromDate, 
        to: toDate, 
        page_size: 300,
        next_page_token: nextPageToken 
      },
      headers: { 'Authorization': `Bearer ${accessToken}` }
    }
  );
  
  meetings.push(...response.data.meetings);
  nextPageToken = response.data.next_page_token;
} while (nextPageToken);
```

**2. Flatten each meeting to nine fields.** Seven fields keep their names and values. The `duration` value is renamed `duration_minutes`, and `has_recording` is converted to the text `'yes'` or `'no'`.

```javascript
const flatMeetings = meetings.map(m => ({
  id: m.id,
  uuid: m.uuid,
  topic: m.topic,
  start_time: m.start_time,
  end_time: m.end_time,
  duration_minutes: m.duration,
  participants_count: m.participants_count,
  host_email: m.host_email,
  has_recording: m.has_recording ? 'yes' : 'no'
}));
```

**3. Build and save the file.** The `Parser` class from the `json2csv` Node package turns the flat objects into CSV text. Then `fs.writeFileSync` writes that text to `outputPath`, and the function returns the path.

```javascript
const { Parser } = require('json2csv');
const fs = require('fs');

const parser = new Parser();
const csv = parser.parse(flatMeetings);

fs.writeFileSync(outputPath, csv);
```